**Accidental and deliberate edits get different treatment**

Accidental edits and deliberate edits are the two classes of change to earlier conversation history that break preserved thinking on the Claude API, on models such as Claude Opus 5.5 and Claude Fable 5.1. Both invalidate the `thinking` blocks that come after the edit point, but the remedies differ. An accidental edit is simply removed from the code. A deliberate one is rebuilt in an append-only form, which adds new content without altering what was sent. Anthropic's own agent products use the same shapes.